# Recipe: a system prompt that asks for progress updates

**You need:** the Python SDK, Claude Opus 5.5 on the Messages API, and the progress updates beta. Progress updates are the short notes, meant for a human observer, that Claude writes between tool calls.

**Step 1. Name the moments.** Tell Claude in the system prompt when an update should appear, for example before the first tool call and at the end.

```python
response = client.beta.messages.create(
    model="claude-opus-5-5",
    max_tokens=16000,
    thinking={"type": "adaptive", "display": "updates"},
    betas=["thinking-display-updates-2026-08-18"],
    system=(
        "Before your first tool call, say what you plan to check. "
        "At the end, say what you found."
    ),
    tools=tools,
    messages=messages,
)
```

Here `client` is `anthropic.Anthropic()`, and `tools` and `messages` are your own tool definitions and conversation.

**Step 2. Try the hard cases.** Run one task at higher effort and another that needs many tool calls in a row. Claude Opus 5.5 produces fewer updates in both situations.

**Step 3. Add a reminder if needed.** When a turn stays quiet despite the prompt, have the app count the tool-calling steps that passed in silence, then send a turn-scoped system message asking Claude for an update.

**Step 4. Budget for the result.** Every extra note is billed as output tokens at full length. Adding a switch that hides the notes changes the screen and leaves that charge as it was.

**Step 5. Read the final note carefully.** The last update is not always the closing summary that you requested. If the response was interrupted, its final progress update can be one that says so.